**When an agent quits early or shrinks the job**

Two symptoms in a Claude Platform agent loop can share a cause: the model finishes before the work is done, or it delivers a smaller version of what was asked. Either can follow from a loop-wide token allowance that was set too tight. That allowance is the task budget, which the model sees running down. Squeezing it to save time is an imprecise method, since a task budget bounds seconds only indirectly.